Which Claude model should an application call once its users start attaching screenshots? The one it already calls will do. A text-only app on `claude-sonnet-5-5` can begin sending screenshots to that same model, and an app on `claude-opus-4-8` can do likewise. No dedicated image model exists to be picked, because the feature that accepts pictures as input, known as vision, is available on every Claude model.